Three rounds in a row, a developer has improved the instructions for a Claude-powered invoice extractor, and each edit looked sound. The test score wobbled but never moved further than it does by chance. She wonders whether a fourth edit is worth running.

The `/claude-api hillclimb` workflow, which improves a Claude app by repeated rounds against a fixed eval, names this exact tell for a stalled loop: two or three consecutive rounds in which the test score has not cleared the noise band, despite changes that should have helped. The noise band is the range in which score movement cannot be told apart from run-to-run variation.

With three such rounds behind her, she should stop iterating on content. The next round goes to categorization: sorting the remaining failures by root cause, to learn which ones an instruction edit could actually fix.